**Briefing: dynamic workflows in Claude Code**

On May 28, 2026, Anthropic's Claude changelog announced a Claude Code feature called dynamic workflows, under the headline "Dynamic workflows let Claude Code run hundreds of subagents." The entry carried a Beta label and described the feature as a research preview available on three plans: Max, Team, and Enterprise.

*The problem.* Anthropic's starting point is that some jobs are "too big for one agent in one pass." It gives two examples. One is a bug hunt across a whole service. The other is a migration that touches hundreds of files.

*The mechanism.* A dynamic workflow has three parts, as Anthropic describes it:

1. Claude Code writes an orchestration script, meaning a script that coordinates the work. Claude Code is the author of that script.
2. The job is fanned out to subagents, the additional agents that take on parts of it. They number from tens to hundreds, they run in parallel, and they all belong to a single session.
3. Claude Code checks the results, and it does so before anything reaches the user.

*The scale.* The headline mentions hundreds of subagents, while the body of the announcement gives the fuller range of tens to hundreds. Both figures refer to subagents running in parallel within one Claude Code session.